**Noticing Claude Code sessions that export no telemetry**

A Claude Code session can end up exporting no telemetry without giving any sign of it. To bring such sessions to attention, version 2.1.275 introduced a warning that appears at startup. It is triggered under a specific condition: an `otelHeadersHelper` has been configured, and that helper fails.